A survey-tagging tool on the Claude API returns one-word labels, yet output tokens make up a surprising share of its bill. The request code sets a model and a prompt and little else.

One possible cause is thinking, the reasoning a model does apart from its visible answer. When a request omits both `thinking` and `effort`, the model's default applies. If that default runs thinking, it becomes a hidden output-token line item that the short labels never reveal.

The cost profile should state what this particular model does when both are unset. Defaults vary by model and change across releases, so the developer looks up the answer in Anthropic's current documentation or the live Models API. Where the response carries it, `usage.output_tokens_details.thinking_tokens` meters thinking spend directly, which lets her confirm the finding on real traffic.